"We tightened every network control we could find, and Claude still searched the web," writes an analyst at a coffee importer, who assumes a rule was misconfigured.

Nothing was misconfigured. In Claude Tag, web search runs on Anthropic's servers. For an environment that Anthropic hosts, no network setting controls it. That includes a Bundle's domain entries, the allow and block rules that apply only to requests passing through Agent Proxy, and it includes the environment's network access setting.

Search differs here from the fetch tool. Pages that Claude opens with fetch also fall outside domain entries, but the environment's network access setting does govern them. Adding more block entries through the Claude Tag API, which is in beta for Claude Enterprise organizations, changes neither search nor fetch.